A massage therapist is going away for a week and does not want clients to pick slots in her GoHighLevel calendar while she is gone. She also suspects her return date may shift by a day.

The `block-time-off` skill in the Appointment Booking for GoHighLevel plugin, a MakeBox plugin for Claude, fits both needs. It blocks hours or days in a GoHighLevel calendar so nobody can book them, and it can change a block or remove it. Each of these happens after approval.

The skill is meant for requests in which someone says block, close or take off time, or mentions being away, on vacation or a holiday. She can say she is on vacation next week and approve the block. If her plans move, she asks for the block to be changed and approves that too.